**PostHog plugin: suggested prompts**

The PostHog plugin for Claude Code takes requests in natural language, and its marketplace listing suggests several examples:

- "What are my top errors this week?"
- "Create a feature flag for 50% of users"
- "Create an experiment to test the new checkout flow"
- "Query page views by country"

These examples touch error tracking, feature flags, experiments and analytics queries in PostHog.